**Q: When a Claude agent run falls behind schedule, can I cut its task budget on the fly to hurry it along?**

Two properties of task budgets work against that plan. A task budget is a token allowance shared by all requests in the loop, which the model sees counting down. It counts tokens, so it limits wall-clock seconds only indirectly. Changing it in the middle of a task also invalidates the prompt cache. And if the new value is too tight, the model may stop early or scale the task down.

When seconds are the problem, choose limits that count seconds: a task timeout enforced by your code, paired with the elapsed time shown to the model.